**Q: Uplift. Fresh inputs. How are old and new run?**

In the Code Modernization plugin's `modernize-verify` command, both the legacy and the new code run on every fresh input, meaning an input Claude invented that development did not use. For an uplift, a move that stays on the same stack, the two sides are the old runtime and the new runtime, and three conditions apply. Both use the same driver and the same flags. These runs never happen while the test suite is running. The old side is built from a scratch copy of `legacy/$system` (the folder holding the legacy code of the system being modernized), never inside that folder.